**Q: I'm building a whiteboard as a Zoom App, and several people will draw at once. What should handle the clashes between their edits?**

For collaborative editing such as text and whiteboards, the Zoom plugin's Collaborate mode guide (in Anthropic's `knowledge-work-plugins` repository) recommends the CRDT pattern with the Y.js library, because it gives conflict-free resolution. The example uses the `yjs` and `y-webrtc` packages. It creates a `Y.Doc` for the shared data and a `WebrtcProvider` that takes the meeting UUID as room name plus a `signaling` server URL:

```javascript
import * as Y from 'yjs';
import { WebrtcProvider } from 'y-webrtc';

const meetingUUID = await zoomSdk.getMeetingUUID();

const ydoc = new Y.Doc();
const provider = new WebrtcProvider(meetingUUID.meetingUUID, ydoc, {
  signaling: ['wss://your-signaling-server.com']
});
```

For production, the guide says to host your own signaling server.